**How much free memory the Claude Code install needs**

About 512MB of memory has to be free for Claude Code to install. The figure comes from the install script itself, which states it after Linux terminates the install for running out of memory. In that situation the script first prints `Installation was killed before it could finish (exit code 137). This usually means the system ran out of memory.` Its next line gives the 512MB amount and tells you to free up memory before running the script another time.